During onboarding at a concert ticket alert service, a new engineer is told that Claude's online lookups have one data handling status whichever version is used. She wants to check the claim before repeating it.

The lookups come from Claude's web search tool, and its data handling terms cover requests to `/v1/messages` that include a `web_search` tool. The tool is eligible for zero data retention (ZDR), with restrictions that apply to Covered Models, and it is eligible for HIPAA.

The version does matter, though. By default, `web_search_20260209` and later versions are not eligible for Legacy ZDR, EFS ZDR or HIPAA readiness, because they use dynamic filtering, in which Claude runs code to filter results before they enter the context window. Setting `"allowed_callers": ["direct"]` on the tool turns dynamic filtering off. The basic version, `web_search_20250305`, predates that feature.